**I'm new to administering Claude for my company, and my manager wants the GitHub numbers for Claude Code switched on. What do I have to do?**

The feature you want is called contribution metrics, which Anthropic released in beta on January 29, 2026 for Claude Team and Enterprise customers. It tracks pull requests and code committed with Claude Code's help. Enabling it takes three steps:

1. Install the Claude GitHub App for your organization.
2. Go to Admin settings > Claude Code and toggle on GitHub Analytics.
3. Authenticate to your GitHub organization.

After that, metrics begin populating automatically as your team uses Claude Code. Anthropic's documentation has detailed setup instructions and guidance on interpreting the metrics.